**The `secret_store` block for `aws_secrets_manager`**

A `secret_store` block whose `type` is `aws_secrets_manager` has two more fields, `region` and `prefix`. It belongs in the settings file of a self-hosted Claude Managed Agents server.

```yaml
secret_store:
  type: aws_secrets_manager
  region: us-east-1
  prefix: cma-server/prod/
```

With this example, the server writes each new vault credential's secret to AWS Secrets Manager in `us-east-1`, under names that begin with `cma-server/prod/`. The prefix is one that you reserve for the server.